The expiration email for a Claude Developer API key is a notice that Anthropic sends before the key expires. It goes to the key's creator, and it depends on the key's lifetime: the key must last at least 3 days. Of the expiration presets in the Claude Console, 7 days and 30 days meet that threshold, while 3 hours and 1 day fall below it.